# Inputs and tool access for self-hosted sessions

A self-hosted sandbox in Claude Managed Agents (beta) moves tool execution onto infrastructure you control, where an environment worker claims sessions from a queue and runs their tool calls. The move narrows how a session receives data, but it leaves the options for MCP servers open.

## Session resources

Only `memory_store` resources can be attached to a session on a self-hosted environment. Including a `file` or a `github_repository` resource makes the API answer with a 400 error. The text of that error doesn't identify the offending type. It reads: "Environment env_... is a self-hosted environment. `resources` are not supported with self-hosted environments."

Scheduled deployments get no exception. One that targets a self-hosted environment may likewise use `memory_store` but not `file` or `github_repository`. When a session needs input files of its own, you stage the files for that session.

## MCP servers

Where code executes and how Anthropic connects to MCP servers inside your network are separate matters. Self-hosting governs the first, MCP tunnels govern the second, and you can adopt either one alone.

A session running in Anthropic's cloud sandboxes can use a tunnel to reach a private MCP server, such as one that fronts a database or an internal API behind a firewall. A self-hosted session can choose between tunneled and public MCP servers. Teams that want both execution and tool access to remain within their boundary use the two features together.

Self-hosting also offers a path with no tunnel at all. You wrap the MCP server as custom tools, and your environment worker serves those tools.